**A pairing session: "Where is the SDK method for this?"**

Two developers are adding Linked billing, which is in beta as part of Claude Platform OAuth, to a Python service so that customers' Claude organizations pay for their Claude API requests.

**Mira:** I'm looking through the Anthropic client for the method that starts an approval, and I can't find one.

**Tomas:** No SDK covers `auth.claude.com`, so we call it over HTTP. The `httpx2` package comes with the Anthropic SDK, and we can use that.

**Mira:** Could we put the details in the redirect URL and avoid the extra call?

**Tomas:** The flow uses a pushed authorization request for that. Our back end posts the approval's details to `/v1/oauth/par`, so they don't pass through the browser. The URL that the browser gets has only `client_id` and `request_uri`.

**Mira:** How does the endpoint know that it's our app calling?

**Tomas:** We send a client assertion, which is a JWT, along with a type string. Here `body` holds the other fields, such as the client ID, scope and user profile ID:

```python
assertion_file = Path(os.environ["CLIENT_ASSERTION_FILE"])
body["client_assertion_type"] = "urn:ietf:params:oauth:client-assertion-type:jwt-bearer"
body["client_assertion"] = assertion_file.read_text().strip()

response = httpx2.post("https://auth.claude.com/v1/oauth/par", json=body, timeout=10)
if not response.is_success:
    raise RuntimeError(f"Request failed: {response.status_code} {response.text}")

query = {"client_id": CLIENT_ID, "request_uri": response.json()["request_uri"]}
approval_url = f"https://auth.claude.com/oauth/authorize?{urlencode(query)}"
```

**Mira:** I'd move that file read to startup.

**Tomas:** Leave it inside the function. The JWT in that file rotates, so we read it for each request. Keep it apart from the federation JWT that the SDK client uses too, because the two usually need different audiences.